A student on a coding course has inherited a half-finished Zoom bot. Typing a command produces no answer, and she cannot tell where the path from keyboard to reply breaks, because she does not know what the steps are supposed to be.

The chatbot lifecycle in the Team Chat skill of the partner-built Zoom plugin, from Anthropic's knowledge-work-plugins repository, gives her the sequence. A user types a `/command` in Zoom. The app's webhook receives a `bot_notification` event. The user's input arrives in `payload.cmd`. The app processes the command, and finally it sends a response via `sendChatbotMessage()`.

With that order in hand, she can check each stage in turn: whether `bot_notification` reaches her webhook, whether her code reads `payload.cmd`, whether the command logic runs, and whether `sendChatbotMessage()` is called at the end. The reply is a step the app itself performs.